A malware-report generator was written for an earlier Claude model, and its developer hand-tuned a token allowance for reasoning on each type of report. His organization is now verified for Claude Mythos 5.2, and he asks what takes the place of those numbers.

His old approach is extended thinking, the manual `budget_tokens` mode on earlier models. Claude Mythos 5.2 uses adaptive thinking instead, in which the model decides how much to think, steered by the effort parameter. On Claude Mythos 5.2 adaptive thinking is always on, so there is no non-thinking mode to plan around.

The control to work with is effort. Its default for Claude Mythos 5.2 on the Claude API is `high`, which is what applies when he sets nothing. His table of token allowances becomes a choice of effort per report type.